Tidying the settings for a boutique hotel's housekeeping-rota agent, a developer spots two secrets that both end in `_KEY` and wonders if one is a leftover that can be deleted.

Both stay. A webhook-triggered self-hosted worker for Claude Managed Agents (beta on the Claude API and Claude Platform on AWS) handles traffic in two directions, and each direction has its own key. `ANTHROPIC_WEBHOOK_SIGNING_KEY`, whose value starts with `whsec_`, lets the handler verify the webhook payloads that arrive. `ANTHROPIC_ENVIRONMENT_KEY` authenticates the worker, the code that claims and runs queued work. With the Python SDK, the environment key becomes the client's auth token:

```python
import os
import anthropic

environment_key = os.environ["ANTHROPIC_ENVIRONMENT_KEY"]
client = anthropic.AsyncAnthropic(auth_token=environment_key)
```

The signing key is exported on the handler host alongside the environment ID and the environment key.